Trimming a custom tool's definition from a Claude Messages API request breaks the conversation if `messages` still hold a running result for a call to that tool. The call may be long over, yet the definition has to come back and stay in all subsequent requests. Removing just the call's late result is no workaround, because its running result depends on the definition too. The API rejects the request with the 400 error `only when the call's tool is a custom tool that the request defines`.